**Fetching one tunnel certificate by ID**

When a developer knows both a tunnel's ID and a certificate's ID and wants only that certificate, the request to Anthropic's API puts the two IDs into the path and uses GET:

```http
GET /v1/tunnels/{tunnel_id}/certificates/{certificate_id}
anthropic-beta: mcp-tunnels-2026-06-22
```

The second line is mandatory for the research-preview Tunnels API, which is subject to change without a deprecation period. Anthropic calls this operation Get Tunnel Certificate.